**HD video from the Zoom web SDK isn't working for a user on Safari. I suspect an outdated browser. Is that plausible?**

Yes, that is the first thing to look at. The Zoom plugin's HD video resolution guide traces Safari HD failures to a lack of support for SharedArrayBuffer, the browser feature that sending 720p video depends on. Its fix is to check that the Safari version is 15.2 or later. The guide's browser support list gives 15.2+ for Safari on macOS and iOS 15.2+, and it cautions that Safari requires newer versions and may have limitations.